**Where a deploy workflow or release checklist should go**

Teams that want Claude Code to follow a step-by-step procedure, such as a deploy workflow, a release checklist or a review process, have a choice of where to write it down. CLAUDE.md, the always-loaded project file, is not the place Anthropic recommended. Its June 18, 2026 article "Steering Claude Code" said procedural instructions should be written as a skill instead. Some skills come with Claude Code already, and where those don't cover a procedure, a user can author a custom skill.